The Morningstar Connector brings Morningstar's data into Claude for Financial Services. A Connector is an integration that links Claude directly to a data provider, and this one offers four things: investment research, fair value estimates, economic moat ratings and proprietary analytical metrics. Users can draw on them within their analysis in Claude rather than moving to a separate platform.